A greeting card shop's C# app has a "playfulness" slider. Its value goes into the temperature option on each chat call to Claude, made through an `IChatClient`. After an upgrade of the `Anthropic` package to version 13.0.0, the slider's setting has no effect.

This is expected in C# SDK v13, the first release that uses Claude API version `2026-10-21`. The `IChatClient` adapters, obtained by calling `AsIChatClient()`, now ignore three sampling options:

- `ChatOptions.Temperature`
- `ChatOptions.TopK`
- `ChatOptions.TopP`

Swapping the slider from `Temperature` to `TopK` or `TopP` would not help, since the adapter disregards all three. The developer searches the codebase for these properties on options passed to the adapter and deletes the assignments. The slider also comes out of the interface, because the value that it sets no longer does anything through this adapter.